**Q: I typed the confirmation to delete our old single sign-on connection. How can I tell it actually went through?**

Refresh the "Identity and access" page and look at the SSO button. When a Claude or Claude Console organization's single sign-on (SSO) connection has been deleted, the button changes from "Manage SSO" to "Setup SSO". Seeing "Setup SSO" after the refresh is your confirmation.

For Claude, the page is at claude.ai/admin-settings/organization, and for Console it is at platform.claude.com/settings/identity. When you are switching identity providers, this check sits between deleting the old SSO connection and setting up the new provider for SSO and provisioning, so do it before you start the new configuration.